**Worked example: Helm values for a new MCP tunnel behind a forward proxy**

A team is installing a new MCP tunnel for Claude Enterprise with Helm and has its `values.yaml` written. Its network's HTTP forward proxy is `proxy.example.corp`, at 10.20.0.15 on port 3128. That proxy is unrelated to `mcp-proxy`, the tunnel stack's own proxy. The stack's setup component and tunnel client will use it to reach Anthropic, which is possible whether or not it intercepts TLS. The team merges these values, keeping its existing `tunnel` key:

```yaml
setup:
  extraEnv:
    - {name: HTTPS_PROXY, value: "http://proxy.example.corp:3128"}
tunnel:
  client:
    extraEnv:
      - {name: HTTPS_PROXY, value: "http://proxy.example.corp:3128"}
networkPolicy:
  egress:
    enabled: true
    anthropic: {port: 3128, cidrs: [10.20.0.15/32]}
    mcpServers:
      - {labels: {app: docs-mcp}, namespace: docs, port: 8080}
      - {cidr: 10.0.12.7/32, port: 9000}
```

Each `extraEnv` list gives one component the address, with the `http://` scheme. `HTTP_PROXY` stays unset. `NO_PROXY` is absent because nothing except Anthropic-bound connections uses the forward proxy.

The `networkPolicy` block is present only because the team uses the chart's egress policy. Under that policy, `mcpServers` names the team's MCP servers, by labels and namespace or by `cidr`. Servers in the release's own namespace need entries too, since the default rule allowing pods there ends with the first entry.

Because the install is new, `anthropic` holds the proxy's port and IP range directly. A running stack would put the proxy under `mcpServers` with its `cidr` and `port`, postponing the `anthropic` edit to a second egress policy change so old pods aren't cut off. With Argo CD, a running stack would also have automated sync off until verification.